**How to hand Claude Code its first task**

Claude Code is an agentic coding tool, and Anthropic's webinar "Claude Code: Foundations" describes it as living in the developer's terminal and repository. The webinar's opening topic explains what the tool is and how to give it a first piece of work. The steps below follow that topic.

1. **Install the CLI.** The command-line interface (CLI) is the first thing to set up, which fits a tool whose home is the terminal.
2. **Point it at a real repo.** The webinar teaches this step with an actual repository.
3. **Run the agentic loop on a live bug.** The first task in the webinar is a live bug, and Claude Code works on it through the agentic loop.
4. **Use plan mode.** Plan mode gives the user a chance to look over the strategy before Claude Code executes it.

The agentic loop mentioned in step 3 has four steps, which the webinar lists in this order:

- read
- plan
- act
- observe

Planning is the second of those four steps and acting is the third. Plan mode, as the webinar presents it, concerns the same ordering from the user's side: the review of the strategy comes first, and execution follows. A newcomer trying Claude Code on a bug can use plan mode to see the intended approach before it is carried out.